**Q: People tell me to keep "untrusted input" away from "powerful tools" in Claude Managed Agents. What counts as each?**

For Claude Managed Agents (beta), untrusted input means text that a person outside your team is able to write. That covers webpages, search results, support tickets, emails, repository files, uploads, MCP server results, custom tool results that carry outside text, and end-user messages you relay.

Powerful tools are `bash`, `write`, `edit`, `web_fetch` and `web_search`, along with MCP tools and custom tools that write or send data, and any tool that uses a credential.

The pairing matters because text in untrusted input can instruct the agent to use a powerful tool it has. Whenever an agent reads such text, check which tools and credentials it holds.